**Prompt caching factors for Claude Sonnet 5.5**

On Anthropic's 478-problem SWE-bench Pro subset, Claude Sonnet 5.5's caching factor was 3.1 at `high` effort and 2.4 at `medium`, with cache reads priced at $0.10 USD per million tokens. The factor states how many times as much the tokens would cost on the Claude Platform without prompt caching, which reuses repeated context. At the model's launch cache-read price of $0.20 USD, the factor at `high` was 2.8. These numbers were re-priced from the token counts recorded in the runs.